Strict per-attempt scoring is the recommended default for a Claude app eval runner that can re-run failed cases. Under it, a case that passed only on a retry counts as a fail, unless the developer deliberately decides otherwise. Every attempt still counts toward cost. More broadly, a runner with case retries has to define explicitly which attempt supplies the grade, transcript and usage stored in the results.